**Keeping input and output guardrails when porting from the OpenAI Agents SDK**

To screen both the user's message and the agent's final answer after a move to the Claude Agent SDK in Python, put the two checks in your own run function. Each check is an ordinary function that returns a pass flag and a replacement message. Bad input gets its rejection back with no client ever opened, and a bad answer is swapped for the override text. The agent loop between those two steps is an `async with ClaudeSDKClient(...)` block that calls `query()` and gathers events from `receive_response()`.

```python
from claude_agent_sdk import ClaudeSDKClient

async def guarded_run(msg, expense_options, input_check, output_check):
    # expense_options: ClaudeAgentOptions; each check returns (allowed, message)
    allowed, rejection = input_check(msg)
    if not allowed:
        return rejection
    messages = []
    async with ClaudeSDKClient(options=expense_options) as client:
        await client.query(msg)
        async for event in client.receive_response():
            messages.append(event)
    answer = messages[-1].result or ""
    ok, override = output_check(answer)
    return answer if ok else override
```